**Paths to Claude where no label check happens**

A labeled document gets no sensitivity label check when a person uploads it to Claude or when Claude Cowork reads it locally. Email has a similar gap, because messages in shared and delegated mailboxes are beyond what Claude for Outlook can check. An organization that blocks Microsoft Purview labels meets these limits in sensitivity label blocking, the public beta that Anthropic announced for Claude Enterprise plans on November 18, 2026.